**Q: Wire format of a browser use tool call?**

Each call from the Claude browser use tool (`browser_toolset_20260801`) is a `tool_use` block in a Messages API response whose `stop_reason` is `tool_use`. Here is one from `claude-opus-5-6`:

```json
{
  "type": "tool_use",
  "id": "toolu_01UvHU5cDyTZ2vXKf5wCkPqR",
  "name": "read_page",
  "toolset_name": "browser",
  "input": { "filter": "interactive" }
}
```

Three fields matter for routing. `name` is the member tool, the specific browser action being requested. `toolset_name` is always `"browser"` for these calls. `input` holds that member's own parameters and nothing else, so there is no `action` field inside it to switch on. A turn may carry more than one such block, so check every item in the response's `content`.